**Does HIPAA eligibility in Claude Managed Agents get decided feature by feature? Wondering whether the built-in tools have their own status.**

There is one status for the whole product: not eligible for HIPAA. It applies to all Managed Agents sub-features, and the agent toolset is one of them. That toolset is the set of built-in tools (`bash`, `read`, `write`, `edit`, `glob`, `grep`, `web_fetch`, `web_search`) you enable with `agent_toolset_20260401`, in beta on every model.

Because the rule spans every sub-feature, no combination of enabled or disabled tools produces an eligible configuration. The endpoints it applies to are `/v1/agents`, `/v1/sessions` and `/v1/environments`.